**Q: A colleague told me Red in the portfolio-monitoring skill from anthropics/financial-services is purely about missing plan by a wide margin. Is that the whole rule?**

That is only half of it. In this skill from the valuation-reviewer agent plugin, Red means more than 15% below plan or a covenant breach risk, and either condition calls for immediate attention. A risk of breaching a covenant in the credit agreement is therefore enough for Red by itself. The other two colours depend on the gap to plan: Green is within 5% of plan, and Yellow is 5-15% below plan and is flagged for discussion. Revenue running 10% below plan, for instance, falls in the Yellow band.